A report that groups threads by agent ID and version will find those values missing on some threads of a Claude Managed Agents (beta) session. Normally a thread holds a resolved config snapshot with `id`, `name`, `model`, `system`, `tools`, `skills`, `mcp_servers` and `version`. An advisor thread holds only `{"type": "advisor", "model": ...}`. A thread whose agent was defined by a workflow or by the coordinator holds the session agent's config minus `id`, `version` and `multiagent`, with its own `name`, `description` and `system`, called the `inline` form. All three shapes arrive in the `agent` field of `SessionThread`.